Intermittent 400 errors appear in the logs of a bike-rental company's operations console, always on the screen listing agent jobs. They follow a pattern: staff scroll a few pages, narrow the date range, and the request fails. Changing rows per page never causes trouble.

The console lists Claude Managed Agents (beta) sessions with `GET /v1/sessions` and keeps sending its saved `page` cursor. That cursor is an opaque token that encodes the `order` (`asc` or `desc`) of the request that produced it. Two changes make it invalid and return a 400 error: using a different `order`, and changing a `created_at` filter so that it excludes the cursor's position. Other query parameters, including the remaining filters and `limit`, can change between paginated requests, which explains why the rows-per-page control works. The fix is to drop `page` and request the first page again whenever the sort direction or date range changes.